**Q: My Claude Managed Agents run is finished. How do I tell the platform I'm done so the container stops and the session quits cluttering my lists?**

Archive it. In Claude Managed Agents, archiving is how you mark a session, environment, or agent as finished. It tears down any live container, stops the resource from counting against your workspace quotas, and hides it from default list views. A session is one self-contained run, an environment is a container template, and an agent is a reusable config of model, system prompt, and tools. Each has its own archive call in the Python SDK, under `client.beta`:

```python
client.beta.sessions.archive(session.id)
client.beta.environments.archive(env.id)
client.beta.agents.archive(agent.id)
```

If you just finished streaming the session's events, wait for its status to settle first, because an immediate session archive can return a 400.